**What to ask an Owner when lookups fail**

Members of a Team or Enterprise organization whose Claude Science lookups can't reach a site should take the problem to an Owner. Ask whether a plugin update introduced the site, since the Owner may have to allow it. Ask also whether two toggles are on: **Allow plugin-listed web requests** and **Allow network egress**. The Owner finds all of this in **Organization settings > Capabilities**. Keep in mind that your organization may not have searching of scientific databases and other websites available. Claude Science is in beta.